A postdoc preparing a fellowship application and the lab head who mentors him both want a disciplined way to choose research problems. They ask whether the same routine fits two different career stages.

The scientific-problem-selection skill in Anthropic's Bio-Research plugin (knowledge-work-plugins GitHub repository) gives each role its own guidance. Postdocs are pointed to all nine component skills, emphasizing independence and risk management, over 1-2 weeks of intensive planning. The occasions are starting a new position, planning independent projects and fellowship applications. Principal investigators focus on Skills 1, 3, 4 and 6, which cover ideation, impact, parameters and adversity. Their occasions are a new lab, a new direction, mentoring trainees and grant cycles. The timeline for them is ongoing, with the skills integrated into lab culture.